When setup turns to what an hour of labor costs, a plant manager answers that the controller keeps those numbers and suggests simply noting her name.

A name alone doesn't satisfy Step 10 of the `onboarding` skill in the Claude for Manufacturing plugin. That step captures the commercial rates: labor rate, burden rate, margin rules and downtime cost per hour. It captures the actual values, "not a pointer to who holds them," so that the `quote-build` and `daily-production-report` skills can price without asking again. If the manager can't get the figures yet, the run still completes, because the skill treats "I'd have to ask" as a complete answer and lists unknowns as gaps. The full rule for handling these rates is in the plugin's `shared/secret-config.md`, and Step 10 applies it.